**Why a thinking block has no title in a Claude API response**

An application that labels Claude's thinking blocks with titles may see no titles at all, or titles on just some of the blocks. When none appear, check whether the request was streamed, since the Claude API sends thinking titles to streaming requests alone. Gaps within a streamed response are expected: a title isn't produced for every block, so display code should handle a block that lacks one. Both behaviors belong to thinking titles, the beta feature requested through this setting:

```json
"thinking": { "display": "titles" }
```